Wage-hour answers, worker-classification checks and handbook supplements differ by jurisdiction, so five skills in Anthropic's employment-legal plugin (claude-for-legal repository) rely on knowing where employees are located: /wage-hour-qa, /worker-classification, /hiring-review, /termination-review and /policy-drafting. To spare users from listing locations from memory, the plugin's cold-start interview first requests a document Claude can read, such as a jurisdiction table, a state-by-state coverage memo, or an HRIS (human resources information system) list of active employee locations. Users who have none can say "no" and take the questions one at a time.